**Q: What goes inside the model block for an Anthropic agent in Terraform?**

For the `anthropic_beta_agent` resource in the Anthropic Terraform provider, the `model` block has one required field and three optional ones. The required field is `id`, the model that will power the Managed Agents agent, for example `claude-opus-5-5`. The optional fields are `effort`, which sets how hard Claude works on each inference call; `inference_geo`, the geographic region for model inference; and `speed`, the inference speed mode. The provider's documented example sets `id`, `effort` and `speed` and leaves `inference_geo` unset:

```terraform
model = {
  id     = "claude-opus-5-5"
  effort = { high = {} }
  speed  = "standard"
}
```